**The four Claude models and what a model choice fixes**

Claude is offered as four models. The model menu lists them in this order: Fable, Opus, Sonnet and Haiku. They differ in three respects: how capable they are, how fast they respond, and how much of a person's usage limit they consume.

Capability here means the knowledge, reasoning and judgment that Claude brings to a task. Picking a model decides how much of it is available. A person can give a model context, such as files or background, and can steer it with instructions, but the model's overall knowledge base and capabilities stay as they are.

The difference between models shows most clearly in two kinds of work. The first is ambiguous work. The second is long work in which a single wrong step affects everything that follows. On such tasks a more capable Claude model is more likely to reach the right answer, and it often gets there in fewer turns. A less capable Claude model has other strengths: it replies faster, and it performs best when the task is specific and more bounded.

Not every user sees all four models. The Claude account plan determines both which models are available and how high the usage limit is.

- The Free plan includes Haiku and Sonnet.
- Paid plans add Opus and give more headroom.
- Access to Fable varies by plan, and on some plans Fable runs on usage credits.

In a workplace there is one more factor, because an admin can set which models appear in the menu. An employee who cannot find a particular model in the menu may therefore be limited either by the plan or by the organization's settings.